**Budgeting for a 900-line survey export**

Tomás builds a polling dashboard whose agent exports survey responses, a job that takes several minutes and returns one line per answer. He prices each export by counting only the text that his tool returns, and he wants to know whether the estimate is complete.

His agent uses async tools on the Claude API: a slow custom tool call gets a running result (`"status": "running"`) at once and a late result, the real output, afterward. The API attaches short text of its own to both kinds, and that text counts toward input tokens. A late result gains one or two tokens for every line of output, so a 900-line export carries roughly 900 to 1,800 extra tokens for its lines. Tomás adds that margin to his estimate. His code neither writes nor parses the added text. Async tools need a model that supports them.